To shut out one claude.ai connector in Claude Code while keeping the rest, you have two tools, and both act on connectors that Claude Code fetches itself. When the change should affect just the project you're in, run `/mcp` and switch the connector off, or back on later. When you want the connector blocked by a list entry and not by a per-project toggle, put it in `deniedMcpServers`.